**Pointing each EFS workspace at a replacement bucket**

To get workspaces onto a replacement Amazon S3 bucket under the Enterprise Frontier Safeguards (EFS) beta, go through them one at a time in the Claude Console, covering each one that relies on the old bucket. Up to two selections are needed before you save. The replacement always goes under **Sealed Safety Data storage**. It also goes under **Safety Case and Transcript storage** if the workspace has the old bucket chosen for that setting.